**Custom tool limits come from your code**

For a custom tool in Claude Managed Agents (beta), the place of execution is your application, which makes your code the thing that limits it. The tool's permission policy is a second limit under one condition: your code has to act on each call's outcome. The deployment's security settings do not secure custom tools.